Tomás runs video-rendering jobs from Claude Code through two MCP tool servers. Calls to the one on the network fail after five quiet minutes, while the local one, which uses the stdio transport, stays silent far longer without trouble.

The difference comes from Claude Code's idle defaults for MCP tool calls: 300000 ms (5 minutes) for network servers and 1800000 ms (30 minutes) for stdio servers. `CLAUDE_CODE_MCP_TOOL_IDLE_TIMEOUT` (v2.1.187 or later) overrides both:

```json
{
  "env": {
    "CLAUDE_CODE_MCP_TOOL_IDLE_TIMEOUT": "900000"
  }
}
```

Saved in `~/.claude/settings.json`, this allows 15 minutes without a response or progress notification. A value of `0` switches the idle check off. Anything else below 1000 becomes one second, and the value is capped at the effective `MCP_TOOL_TIMEOUT`. IDE servers and SDK in-process servers aren't affected, and stdio servers were exempt before v2.1.203.